A support lead named Tomás has a list of request paths with blanks in curly braces, and he is unsure whether each blank wants a name or a number. The endpoint reference of the `sentry-api` skill in Anthropic's claude-tag-plugins repository defines four placeholders for Sentry REST API paths, and they are not all the same kind of value.

- `{org}` is the organization slug, a string such as `acme`.
- `{project}` is the project slug, a string such as `backend`.
- `{issue_id}` is the issue's numeric ID.
- `{event_id}` is the event's 32-hex-character ID.

For organization `acme` and project `backend`, the path for one project becomes:

```
GET /api/0/projects/acme/backend/
```

Tomás keeps the final slash. The reference says that most endpoints accept a trailing slash and a few require it, and the paths it lists are written with one.